Anthropic's guide "Zero Trust for AI Agents" makes a case against relying only on threat-by-threat defense for agentic AI systems. In its chapter on applying Zero Trust to agentic AI services, the guide argues that identifying and mitigating current threats keeps an organization reactive, "always chasing the next exploit." Its alternative is to build agentic solutions on Zero Trust principles, which it says puts the organization on firmer ground.